Nadia administers a Kubernetes cluster where labeled pods run Claude Code sessions with restricted networking. She notices that a pod created without the label would escape the restriction.

When switching Claude Code self-hosted runners to the egress rule for the self-hosted Agent Proxy (public beta), Kubernetes setups also block traffic for pods that lack the `egress: agent-proxy` label. From a shell with access to the cluster, Nadia applies this default-deny policy:

```yaml
apiVersion: networking.k8s.io/v1
kind: NetworkPolicy
metadata:
  name: claude-runner-default-deny
  namespace: claude-runners
spec:
  podSelector: {}
  policyTypes: [Ingress, Egress]
```

Before applying it, she must move the orchestrator, a proxy pod, and other workloads out of the runners' namespace, because the policy cuts them off from DNS, the Kubernetes API, and the Anthropic API. Teams that run runners outside Kubernetes skip this step.